**Auditing the organization's "Computer use" setting**

Letting Claude view the screen and operate the mouse and keyboard of a member's own computer depends on two things: the member's role must allow it, and the organization's "Computer use" setting governs whether such members may do it. When that setting changes, `GET /v1/compliance/activities` in the Compliance API returns an update whose `current_value` always contains a boolean for the new state. Look for the type `claude_computer_use_enabled`, whose object name is `ClaudeComputerUseEnabled`.